# Worked Example: Reading an A/B Test on Conversion

Suppose a team has shown variants A and B of a signup page to separate groups of visitors and asks whether B converts better. The steps below apply the `statistical-analysis` skill from Anthropic's Data Analyst plugin (anthropics/knowledge-work-plugins).

**Set the hypotheses.** The null hypothesis (H0), the default assumption, is that the variants do not differ. The alternative hypothesis (H1) is that they do.

**Fix alpha.** The significance level is typically 0.05, which accepts a 5% chance of a false positive.

**Pick the test.** Conversion is a binary outcome, so the skill's choice is the z-test for proportions. Had the team compared the means of two groups on normally distributed data, the independent t-test would apply. Before/after measurements on the same entities would call for a paired t-test.

**Check the counts.** The rule of thumb for proportions is a minimum of 30 events in each group for basic reliability. A small effect, such as a 1% conversion rate change, may require thousands of observations per group. A significant p-value does not rescue a small sample. The skill supplies wording for that case: "With only 200 observations per group, we have limited power to detect effects smaller than X%".

**Compute and interpret.** Calculate the test statistic and p-value. If p < alpha, reject H0 and treat the result as evidence of a real difference.

**Write it up.** The skill tells Claude always to include three items:
1. The effect size, or how big the difference is. Its example is "Variant B improved conversion by 0.3 percentage points".
2. The confidence interval, which is the range of plausible true effects.
3. The business impact, expressed in revenue, users or other business terms.